**Three reference skills in the CoDesign plugin, compared**

CoDesign, a design plugin in the Claude marketplace, lists animate, api, brand, create, formats and guide as its included skills, alongside a component named Codesign. Three of the six supply reference information: api, guide and formats. They answer different kinds of question.

| Skill | What it holds | Kind of question it answers |
|---|---|---|
| api | Authoritative TypeScript signatures for the CE.SDK CreativeEngine | The exact signature, parameter types or return type of an `engine.*` method |
| guide | CE.SDK Node.js reference docs, guides and configuration pages | How something the engine can do is explained in prose, recipes or concept docs |
| formats | One file per screen or print format | What the reference says about a given canvas format for a CoDesign design |

The api and guide skills both document CE.SDK, and they differ in form. The api skill is the one to use whenever precision about a method is needed, since it gives the types themselves. The guide skill gives explanation, and the topics named in its description include text, fills, colors, export, video and templates.

The formats skill concerns the canvas. Its files include ig-post, ig-square, ig-story, tiktok, yt-shorts, widescreen, linkedin-post, x-post, youtube-thumbnail, deck and poster, so it spans both screen and print.

A question about what an `engine.*` method returns goes to api, a search for a recipe on video goes to guide, and a question about the youtube-thumbnail canvas goes to formats.